An operations lead at a logistics firm has services scattered across different places and networks: a web app in one spot, an API in another, and an AI model somewhere else. A colleague suggests an ngrok plugin for Claude, and he asks what ngrok actually is before agreeing.

ngrok's listing in the Claude marketplace answers this directly. It calls ngrok "developer infrastructure that routes and secures traffic to your apps, APIs, and AI models." The listing adds that ngrok manages connectivity between all of the tools and platforms used to put services online, "no matter where they're deployed or what network they're on." That last clause is the one that matters for his case, since by the listing's account the spread of his services across locations and networks does not rule ngrok out.